# Skills on disk: structure and location in the Claude Agent SDK

An Agent Skill gives Claude a specialized capability that it invokes when relevant. The Claude Agent SDK, in both TypeScript and Python, has no programmatic API for registering skills. Each one is a directory that holds a file named `SKILL.md`:

```text
.claude/skills/security-check/
└── SKILL.md
```

The file has two parts. YAML frontmatter sits at the top, and Markdown content follows it.

```markdown
---
name: security-check
description: Run a security vulnerability scan
---

Analyze the codebase for security vulnerabilities including:
- SQL injection risks
- XSS vulnerabilities
```

The `description` field deserves the most care, because it determines when Claude invokes the skill.

Where you save the directory sets its discovery level, meaning the range of projects in which the skill is found. Two levels are the most common. A project skill lives under `.claude/skills/` and is available in the current project alone. A personal skill lives under `~/.claude/skills/` and follows you across all your projects. Default `query()` options load both. If you set `settingSources` (TypeScript) or `setting_sources` (Python) explicitly, include `'project'` to keep the first kind and `'user'` to keep the second.

Skills have an older relative, the custom command file, which is a flat Markdown file in `.claude/commands/` whose filename becomes the command name. These files still work. Saving `.claude/commands/deploy.md` creates `/deploy`, which behaves as a skill at `.claude/skills/deploy/SKILL.md` would. Skills are the recommended successor to this form.